Only a subset of the allotropy library's vendors is covered by the auto-detection built into `scripts/convert_to_asm.py`, the script that converts lab instrument files to Allotrope Simple Model (ASM) format. A file that the script fails to recognize may therefore still come from a vendor that allotropy handles. Alongside that caveat, Claude is told to confirm allotropy support for a user's file first and to turn to manual parsing only afterward. Both points come from instrument-data-to-allotrope, a skill in the bio-research plugin of Anthropic's knowledge-work-plugins repository.